**Reading a SKILL.md file: the internal-comms header, annotated**

Anthropic introduced Agent Skills as a new way to build specialized agents using files and folders, so that expertise, procedures and best practices become reusable capabilities. For a developer who wants full control, the format is simple: a folder holds a SKILL.md file of Markdown instructions, and reference files, executable scripts or code can be added. Anthropic's Agent Skills page shows an example called internal-comms, which opens like this:

```
---
name: internal-comms
description: A set of resources to help me write all kinds of internal communications, using the formats that my company likes to use. Claude should use this skill whenever asked to write some sort of internal communications (status reports, leadership updates, 3P updates, company newsletters, FAQs, incident reports, project updates, etc.).
license: Complete terms in LICENSE.txt
---
```

**The `---` lines** mark off a header block with three fields.

**`name`** identifies the skill as internal-comms.

**`description`** does two jobs. Its first sentence says what the skill is, and its second says when Claude should use it.

**`license`** points to LICENSE.txt for the complete terms.

Three Markdown sections follow the header: "When to use this skill", "How to use this skill" and "Keywords". The first of them lists seven kinds of communication that the skill covers:

- 3P updates (Progress, Plans, Problems)
- Company newsletters
- FAQ responses
- Status reports
- Leadership updates
- Project updates
- Incident reports

As the description states, the skill is for writing these in the formats that the company likes to use.